**Programs page or Data retention page: where is the gap?**

On the Claude Console's **Programs** page, a missing **Configure** control means you should check your access to Enterprise Frontier Safeguards (EFS). The **Data retention** page plays a part in another case: **Organization** should be selected there, and you should hold the Organization Admin role. Those are the two checks when **Encryption keys** doesn't show. Escalate to the account team or Anthropic support once a day has passed since you gained EFS access and that control still hasn't appeared.